A developer starting a new MCP tunnel integration should skip the deprecated Archive Tunnel Certificate endpoint that the Admin API exposes under `/v1/organizations/tunnels`, since it is scheduled for removal after a migration window. Two things are needed for the current approach: the beta header `anthropic-beta: mcp-tunnels-2026-06-22` and a WIF token that carries the `workspace:manage_tunnels` scope. With that header and token, the integration sends its requests to the replacement, `/v1/tunnels` on the Claude API.